Diego numbers Claude's planned steps with his own counter, hoping the numbers match those in later status changes, because he could not find an identifier when each step was created. In the Claude Agent SDK, the input of the `TaskCreate` tool never contains the assigned task ID. The ID arrives afterwards, on the user message that carries the matching `tool_result` block, as `task.id` inside that message's `tool_use_result`. In TypeScript:

```typescript
if (message.type === "user" && Array.isArray(message.message.content)) {
  for (const block of message.message.content) {
    if (block.type !== "tool_result") continue;
    const out = message.tool_use_result as { task?: { id: string } };
    if (out?.task?.id) console.log(block.tool_use_id, out.task.id);
  }
}
```

The block's `tool_use_id` links the result to its `TaskCreate` call. `TaskCreate` is a default tool only on Claude Opus 4.7, Claude Sonnet 4.6, Claude Haiku 4.5 and earlier models (Claude Code v2.1.268 and later). Elsewhere, `CLAUDE_CODE_ENABLE_TODO_TOOLS=1` in `env` opts in.